**My integration test archives a Managed Agents memory store twice, then deletes it. How many webhooks should it assert?**

Expect two distinct events. The first archive fires `memory_store.archived`. The second archive targets a store that is already archived, and that emits nothing. The delete fires `memory_store.deleted`, which applies even when the store was archived beforehand.

Environments follow the same rules: `environment.archived` on the first archive, silence on a repeat, and `environment.deleted` when an archived environment is deleted.

Count unique top-level event `id` values instead of raw requests, because an endpoint can receive the same event more than once. Avoid asserting order as well, since a `.deleted` event can reach you before the `.archived` event for the same resource.